**How to fill in a clear finding with clinical-note-extract**

These steps follow Step 2 (Extract) of the clinical-note-extract skill in Anthropic's anthropics/healthcare repository. They apply when a clinical note contains at least one clear candidate span, a passage that answers a variable in the extraction schema.

1. Choose the best candidate. If the schema marks the field `multivalued`, emit an entry for each candidate instead.
2. Set `value` to what the note states. Parse numbers, keep dates at the precision written, and trim strings. Do not extrapolate precision and do not convert units.
3. Copy the verbatim text into `span`, with enough context to make it unambiguous. The containing phrase or sentence is typically the right amount.
4. Record `location` as the section header, the approximate line, or both.
5. For a numeric value, set `unit` to the unit as the note wrote it. Use null if the note gave no unit.
6. Check whether the schema marks the field `finding: true`. If it does, assign the three assertion axes according to `references/assertion-classes.md`: `presence` (present, absent or possible), `temporality` (current, historical or hypothetical) and `experiencer` (patient, family_member or other). Set only the axes that the note moves off their default. For any other field, omit all three.
7. Once every variable has its entry, return the record in the output shape defined in rules.md.
8. Move on to Step 3, code validation, for each field whose schema says `type: code`.